You can own a Slack workspace and still be unable to list its channels in the Claude Tag API, the beta offered to Claude Enterprise organizations. The listing returns `404`, as does a List Slack Workspaces filter on the workspace's Slack ID or a lookup of a channel there that hasn't been set up. Setting up a channel in the workspace remains possible and creates the workspace's record too, with no settings stored. This state describes a workspace that is yours only through an Enterprise Grid connection and isn't set up.